Zanele, a developer at an event-ticketing business, has a new Workspace in her company's Anthropic organization. She wants to attach it to an existing identity rule, then check which workspaces that rule now has.

One path in Anthropic's beta Organization API serves both steps, and the method chooses the action. A `POST` is Add Federation Rule Workspace, which adds a workspace to a federation rule. A `GET` is List Federation Rule Workspaces, which lists the rule's workspaces:

```
POST /v1/organizations/federation_rules/{federation_rule_id}/workspaces
GET  /v1/organizations/federation_rules/{federation_rule_id}/workspaces
```

Zanele sends the `POST` first and the `GET` afterward, using the same `federation_rule_id`. Both calls require an OAuth access token with the `org:admin` scope, from `ant auth login --scope org:admin` or a workload identity federation rule. Admin API keys are not accepted.